**Claude Tag settings can be inherited, so how can I see where a Slack channel's value actually came from?**

Read the `sources` attribute of the `anthropic_beta_claude_tag_slack_channel` resource in the Anthropic Terraform provider. For each setting, it reports the settings level that the value in `settings` comes from, such as the channel itself or its workspace. It has an entry for each of the six settings: `enabled`, `environment_id`, `guest_policy`, `instructions`, `model` and `reply_mode`.

The attribute is read-only, so it is for inspection and cannot be set in configuration. Five of the entries report one level. `sources.instructions` is the exception: it is a list, because more than one level can contribute text to the instructions.